Dropping a tool definition between a paused Claude API response and the request that resumes it can produce a validation error. The cause is a pending call: the last block of the paused turn can be a `server_tool_use` block whose Anthropic-run tool, such as web search, is still unexecuted, and the API rejects a follow-up that lacks it. Resending identical tools preserves the tool state, which is one of the rules for handling the `pause_turn` stop reason.